"Write like a helpful person, not a robot" is the last of five rules for interface text, and it carries the label Human. The four before it ask for wording free of jargon and ambiguity that says exactly what is meant (Clear), the fewest words that still carry the full meaning (Concise), identical terms for identical things everywhere (Consistent), and words that each help the user reach their goal (Useful). Together they are the principles of the ux-copy skill in Anthropic's Design plugin.